**Self-hosted Claude Managed Agents: requesting access**

Self-hosted Claude Managed Agents requires access, and the request goes to your Anthropic account team. People who belong to a Claude Console organization that has already been granted access take a different route: they sign in to the Claude Console at https://platform.claude.com and switch to that organization.